"Creating high quality AI outputs" is a 10-minute video in Claude Academy's "AI Fluency for K-12 Educators" course. It follows Ms. Okafor, a 7th grade science teacher, as she uses AI to draft a differentiated informational text for a wide range of readers. She then applies her content expertise to evaluate and revise what the AI produces. The video demonstrates how specific context, iterative feedback and pedagogical judgment turn a generic AI draft into something that fits a real classroom.